**Decision Guide: Which Claude Managed Agents Feature Fits the Need?**

Anthropic introduced dreaming, multiagent orchestration, outcomes, and webhooks for Claude Managed Agents at Code w/ Claude SF 2026. Each addresses a different need.

| If the need is… | Use | What it does |
|---|---|---|
| Agents that improve from one run to the next | Dreaming | A scheduled process reviews earlier sessions, surfaces patterns, and curates memory |
| Work split among specialists | Multiagent orchestration | A lead agent delegates to subagents working in parallel |
| Output held to a defined standard | Outcomes | A separate grader checks each result against a rubric |
| Word that a run has finished | Webhooks | A webhook notifies the developer when the agent is done |

Choose **dreaming** when the same mistakes keep recurring, or when shared workflows and team preferences should carry forward. Dreaming pulls these into a more useful memory store, and its effect comes between runs.

**Multiagent orchestration** suits a job that specialists can divide. The subagents share a filesystem, while each one has its own model, prompt, and tools, and the Claude Console makes the whole flow traceable.

Turn to **outcomes** when a good result can be described in advance. The developer writes that description as a rubric. The grader works in its own context window and returns the agent to revise until the bar is met.

**Webhooks** pair with outcomes. After an outcome has been defined, the developer can let the agent run and wait for the notification.